**I started a Claude Code session in the background. Can I pick it up with `/resume` like a normal one?**

Yes, as of Claude Code 2.1.144, which added `/resume` support for background sessions. Sessions started with `claude --bg` or from agent view appear in the list alongside interactive sessions, and they are marked with `bg` so you can tell them apart.

That release also changed which model a resumed session runs on. Resumed sessions keep the model they were using, instead of picking up a `/model` choice that was made in another session.